An engineer at a commercial laundry service normally repeats the same lockdown settings under every container by hand. Connecting the pickup-scheduling server to claude.ai, she starts drafting them again.

The reference `docker-compose.yaml` for an MCP tunnel in Claude Enterprise already has them in one place. It defines three services, `setup`, `mcp-proxy` and `tunnel-client`, and each pulls in a shared hardening block with the line `<<: *hardening`:

```yaml
x-hardening: &hardening
  user: "65532:65532"
  read_only: true
  security_opt:
    - no-new-privileges:true
  cap_drop:
    - ALL
  logging:
    options:
      max-size: "10m"
      max-file: "3"
```

All three containers thus run as user and group `65532`, are read-only, can't gain new privileges and drop all capabilities. Their log options are `max-size` `"10m"` and `max-file` `"3"`. The file is a reference deployment, so she remains responsible for adapting it to her organization's security requirements.